If a lawyer answers a setup question briefly, a single follow-up is allowed, such as "12 months — is that a cap on direct damages only, or total liability?" Drilling further is ruled out, since the point can be raised later when it comes up in a real review. Form-like phrases such as "please provide" and "configure your settings" give way to "what's the deal with" and "tell me how your team works". This warm, curious manner of a well-prepared new hire is what the `cold-start-interview` skill prescribes for Claude in Anthropic's commercial-legal plugin (claude-for-legal repository).